Crash restarts of Claude Code background sessions, the conversations that run without a terminal attached, changed in v2.1.211. A session restarted after a crash began being told that it had been restarted. In the same release, a restarted session that had been backgrounded with `←` or `/background` stopped resuming an interrupted response when that response was older than about an hour.